`S1_TASK` is the prompt for the first session of the memory demo in the Claude Cookbook context engineering notebook (Python, March 2026), which uses the Claude API's client-side memory tool, `memory_20250818`. Its last sentence names the place for notes, the `/memories` directory, and gives the reason for writing them: a later session will use them.

```python
S1_TASK = """Compare four model organisms for aging research: C. elegans, mouse,
killifish, and yeast. For each one, summarize lifespan, genetic tractability,
and translational relevance. Read the review documents and save your
comparative findings to /memories so a follow-up session can build on them."""
```